**Which tool helpers reject bad input automatically**

Once a tool streams its input unbuffered through `eager_input_streaming`, schema checking becomes the client's job, because the Claude API has stopped validating the parameter. Two helpers for the Claude SDK Tool Runner (beta) take care of that step, keeping schema-failing input away from the tool's `run` code. In TypeScript the helper is `betaZodTool`, which relies on a Zod schema. In Python it is the `@beta_tool` decorator, provided the function's parameters are typed.